A business school lecturer wants a worked exercise on how long new hires take to earn back what they cost. She needs one with several outcomes for students to compare.

The ROI (return on investment) section of `hiring_decision.md`, a sample report in anthropics/claude-cookbooks, fits this. Its company, TechStart Inc, and its figures are fictional. The team grows from 25 to 28 engineers, a 12% capacity increase. A 1.5x senior-versus-junior productivity multiplier raises the effective gain to about 18%.

Three revenue scenarios follow: A, accelerated product development ($144,000 annually); B, technical debt reduction ($300K+ annually, long-term); and C, quality improvements that cut churn, meaning customer loss, from 2.5% to 2.0% ($144,000 saved annually).

Payback is the $909,000 first-year investment divided by annual impact. The conservative case (A only, $144K) takes 6.3 years, the moderate case (A + C, $288K) 3.2 years, and the optimistic case (all, given as $444K) 2.0 years.